A small studio's fantasy game generates tavern gossip with Claude Haiku 4.5. Months ago a developer added randomness settings to a shared request builder, one set for lively character chatter and another for steadier quest text. Now the studio is moving the game to Claude Haiku 5.5, and she wonders which values to carry over.

None of them carry over. Those settings are the sampling parameters `temperature`, `top_p`, and `top_k`, and migrating Messages API code to Claude Haiku 5.5 means removing all three from requests. The step applies whether the starting model is Claude Haiku 4.5, Claude Haiku 3.5, or Claude Haiku 3. She deletes the fields from the shared builder, so a request looks like this:

```json
{
  "model": "claude-haiku-5-5",
  "max_tokens": 16000,
  "messages": [{ "role": "user", "content": "Write a rumor for the innkeeper." }]
}
```